**Q: Downtime on the morning-plant-pulse dashboard: ranked by duration or by count? Where does `Other` go? What about losses that have no rate?**

Both rankings appear. The Today panel of the Operations Command Center, produced by the morning-plant-pulse skill in the Claude for Manufacturing plugin, ranks downtime once by minutes and once by frequency. The `Other` share is never placed in either ranking; it is stated as a finding of its own.

Priced losses follow downtime on the panel. That section names the source of the rate used to price them, and any quantity left unpriced is listed along with the reason it was not priced, so unpriced items remain visible on the page.